**Q: I'm thinking about leaving Claude Pro. I'd like a copy of my data, and I want to know what I can erase. Where should I look?**

The Consumers collection in the Anthropic Privacy Center (privacy.claude.com), which serves the Claude Free, Pro and Max plans, has four articles for this. "Export your Claude data" is the one about getting your copy. "Deleting Claude accounts" covers removing the account itself. To clean up individual chats instead, read "How can I delete or rename a conversation?", which handles renaming too. For the broader question of whether data you sent through Claude can be deleted, see "Can you delete data sent via Claude?".